**Disconnect on the local Microsoft 365 connector**

**Disconnect** is an item in the menu on the local Microsoft 365 connector's row in Claude Desktop on 3P. Selecting it signs the user out and deletes the connector's stored tokens. It has one limit: if the user signed in through the OS identity broker (the system account picker on Windows and macOS), the device's work or school account belongs to the operating system and stays in place. Ending the sign-in in that case means removing the account in Windows Settings (**Accounts → Access work or school**) or in macOS Company Portal, or revoking the user's sessions in Entra.